Dividing the character count by four is how a car-rental chatbot currently guesses the size of each reply that Claude streams. The owner would like a reported number in place of the guess.

The Claude API sends one in the stream. Token usage arrives in the `message_delta` event, which carries message-level updates. For a client reading raw Server-Sent Events over HTTP, the `usage` object sits beside `delta`, not inside it:

```
event: message_delta
data: {"type":"message_delta","delta":{"stop_reason":"end_turn"},"usage":{"output_tokens":12}}
```

The chatbot parses that `data:` line and records `usage.output_tokens`, which is `12` in this example. If the team uses the TypeScript SDK, the completed message offers the count too: after `await stream.finalMessage()`, it is read as `finalMessage.usage.output_tokens`.